Twenty endpoints per page is the page size when listing organization webhook endpoints through the Claude API's beta `GET /v1/organizations/webhooks` call without choosing one. The largest page available holds 100. Page size is controlled by the optional `limit` query parameter, whose minimum and default value, `0`, is read as 20. As with any request to this path, `anthropic-beta: webhooks-2026-10-07` has to be sent.

```bash
curl "https://api.anthropic.com/v1/organizations/webhooks?limit=100" \
    -H 'anthropic-beta: webhooks-2026-10-07' \
    -H "Authorization: Bearer $ANTHROPIC_API_KEY"
```